The hands-on tutorial for Claude on Google Cloud shows how to connect Anthropic's Claude to BigQuery through Cloud API Registry. Following it, a developer builds an agent that does three things using natural language: it discovers datasets, reads schemas, and runs SQL queries. Anthropic links to the tutorial from the training and resources part of its Claude on Google Cloud page.